The permission screen is the page where a person allows an OAuth client, such as Claude, to access their account with your product. In connector sign-up with Claude (beta), your authorization server always shows it, including when the request has `idp_hint=claude`. Anyone can put that parameter on a URL, so it says nothing reliable about the person or the client. The screen displays three details:

* The client's name
* The host of the client's `redirect_uri`
* The email address of the person's account with you